An engineering manager at a small software firm is putting together a reading and viewing list for her team. Several developers have asked how other companies run coding assistants somewhere other than a laptop, and she wants a talk from someone who built such a system.

One match is the Code with Claude San Francisco session "Giving coding agents their own computers: how Cursor built cloud agents." Alexi Robbins, Head of Engineering for Cursor's async agents, presented it. The session covers how Cursor gave each agent its own isolated virtual machine (VM), so that agents can write code, spin up browsers, test their own changes and deliver merge-ready pull requests in parallel. A recording is offered on the session's page on claude.com, which she can share with the team.